**Q: Before I write any real code, I'd like to poke at a Managed Agents thread from my terminal. What's a complete curl command against Anthropic's own API?**

Set `SESSION_ID`, `THREAD_ID` and `ANTHROPIC_API_KEY` in your shell, then call the beta List Session Thread Events endpoint:

```bash
curl https://api.anthropic.com/v1/sessions/$SESSION_ID/threads/$THREAD_ID/events \
    -H 'anthropic-version: 2026-10-21' \
    -H 'anthropic-beta: managed-agents-2026-04-01' \
    -H "Authorization: Bearer $ANTHROPIC_API_KEY"
```

This is a GET request with no body. The API key travels as a bearer token in the `Authorization` header. A 200 response contains `data`, the thread's events ordered by `processed_at`, and `next_page`, a cursor that is null when no further results exist. Claude Platform on AWS and Google Cloud use different URLs and credentials.